The Zoho Show plugin for Claude, listed in the Claude marketplace for creating, editing and managing presentation decks, includes two slide text tools. Both names start with `createSdkPresentationSlideText`; one ends in Edit and the other in Style. They are the last two entries in the listing's tool list:

```
createSdkPresentationSlideTextEdit
createSdkPresentationSlideTextStyle
```